The `/hookify` command of the Hookify plugin for Claude creates a rule from natural language. The user types the command followed by a plain instruction describing the unwanted behavior. A rule here is a guardrail that warns about or blocks that behavior. Two example invocations are:

```
/hookify Warn me when I use rm -rf commands
```

```
/hookify Don't use console.log in TypeScript files
```